Left alone, an agent pursuing an outcome (a rubric-graded end result) in Claude Managed Agents (beta) keeps iterating until it succeeds or has no iterations left. A developer who only wants to nudge the work in progress can send an optional `user.message` event. One who wants to pause the outcome and make way for a new one needs a different event, after which `span.outcome_evaluation_end` reports a `result` (C# and Go: `Result`) of `interrupted`, whether or not evaluation had started. That event is `user.interrupt`.